`agent.message` and `agent.thinking` are the only values that the `event_deltas` parameter accepts on a Claude Managed Agents (beta) stream. The parameter selects which event types get live previews, and as the query parameter `event_deltas[]` it is repeated once per type. A request may carry at most 100 values. Any other value, or more than 100, results in a 400 error naming `event_deltas`. A valid Python SDK call:

```python
stream = client.beta.sessions.events.stream(
    session_id=session.id,
    event_deltas=["agent.message"],
)
```